A gardening advice app sends plant-care guides to Claude with each question. The answers clearly use the guides, yet no references come back, and the "Sources" panel in the app stays empty.

The developer used the Claude API's `search_result` blocks, which carry text along with a source and title, and filled in only the four required fields: `type`, `source`, `title` and `content`. Citations are off by default for these blocks. Turning them on means adding the optional `citations` object, whose boolean `enabled` field must be set to `true`:

```json
{
  "type": "search_result",
  "source": "https://example.com/tomatoes",
  "title": "Growing Tomatoes",
  "content": [{"type": "text", "text": "Water deeply twice a week."}],
  "citations": {"enabled": true}
}
```

The setting belongs on every search result in the request, since they all have to match. After that, Claude cites the guides automatically when its text draws on them.